A property-maintenance company tried letting its dispatch agent start workflow runs, then decided against it. The developer deleted those lines from the Terraform configuration and applied, but the agent still has the capability enabled.

That is how the Anthropic Terraform provider treats the `multiagent_20261001` settings of a Claude Managed Agents agent. This type lets an agent delegate to subagents, start workflow runs, and consult an advisor model. When `subagents`, `workflows`, or `advisor` is removed from the configuration, the agent keeps whatever value it already has.

Switching a setting off takes an explicit `disabled = {}` inside it. On the dispatch agent's `anthropic_beta_agent` resource, which calls a beta API, the developer restores the setting in this form and applies:

```hcl
multiagent = {
  multiagent_20261001 = {
    workflows = { disabled = {} }
  }
}
```

The same `disabled = {}` form turns off `subagents` or `advisor`.